**Q: I want to make Claude's check required in GitHub so it goes red and stops merges when bugs turn up. Will that work?**

Not as a bug gate. The **Claude Code Review** check run, posted by the managed Code Review service when Claude reviews a pull request, concludes as neutral. After some pushes where Code Review keeps an earlier review's result instead of starting a new review, it concludes as skipped.

GitHub treats both neutral and skipped as passing for a required check. Marking **Claude Code Review** as required therefore won't stop a merge because of findings. To gate a merge on them, have your own CI read the count of findings at each severity level from the check run.